**How to request a competitive landscape analysis with the financial-analysis plugin**

The financial-analysis plugin is one of the vertical plugins in Claude for Financial Services, Anthropic's GitHub repository anthropics/financial-services. Vertical plugins package skills, slash commands and data connectors for a given financial-services vertical, and the README notes that they can be installed on their own. For mapping competitors, the plugin offers the `competitive-analysis` slash command, whose description is "Create a competitive landscape analysis".

**1. Choose a subject.** The command's argument hint is `[company or industry]`, so you can name one company or an entire industry.

**2. Run the command with that subject.** An analyst studying an industry might pass "regional banking" as the argument. The command instructs Claude to use the argument it was given, load the `competitive-analysis` skill, and build a competitive landscape analysis for that industry. Passing a company name works the same way, with the company as the subject.

**3. Or run it with no argument.** When neither a company nor an industry is supplied, the command tells Claude to ask what you want to analyze. You then name the subject in your reply.

**4. Verify the result.** The repository's README says that nothing in anthropics/financial-services is investment, legal, tax or accounting advice. It describes the repository's agents as drafting analyst work product for review by a qualified professional, with every output staged for human sign-off, and it places responsibility for verifying outputs on the user.

| What you supply | What the command tells Claude to do |
|---|---|
| A company | Load the skill and analyze that company's competitive landscape |
| An industry | Load the skill and analyze that industry's competitive landscape |
| Nothing | Ask the user what they want to analyze |